Someone in a support chat might falsely claim that a paid membership is free. Software engineer Clara Park gave that as an example of prompt injection, which safeguards running during the conversation are meant to counter. Topic classification, sentiment analysis, and hallucination checks come later, in their own analytics pass after the conversation has finished. This split between live safeguards and after-the-fact analytics is part of the multi-model architecture that Delight.ai runs for its customer support AI agents.